A sales and stock CSV is all that an owner without Shopify or Square needs for stock planning in Anthropic's Small Business plugin; that file is the fallback of `inventory-planner`, whose connected path calls for one of those two. For payroll, an uploaded timesheet becomes a validated run sheet when neither Gusto nor QuickBooks Payroll is connected. Posting the journal is an optional step that depends on a ledger with a write path. The payroll skill with these rules is `payroll-prep`.